How much did Claude reason on a given call? Under adaptive thinking on Claude Platform, the developer sets no token budget and Claude picks the amount itself, so the answer comes from the response. Open `usage`, then `output_tokens_details`, and read `thinking_tokens`. A response carrying `{"usage": {"output_tokens": 505, "output_tokens_details": {"thinking_tokens": 163}}}` reports 163. To learn whether a new system prompt line or effort level had an effect, follow this number over a sample of real requests.